Aiko is writing a chat notification that says whether a teammate turned a Claude Code plugin on or off. Her draft treats an empty "before" value as proof that the plugin was brand new, and some of the messages turn out to be wrong.

The data comes from the `claude_code_user_plugins_updated` activity in the Compliance API feed (`GET /v1/compliance/activities`), which records updates to a user's plugin selections on Anthropic servers. When a single plugin's state changed, `new_value` holds the targeted plugin's new enabled state and `previous_value` holds its earlier enabled state.

A null `previous_value` has two possible causes: the plugin did not exist before, or several plugins changed in that update. Aiko's assumption covers only the first. Her notification should describe an on or off switch only for single-plugin changes and should not read a null `previous_value` as "new plugin" by default.